**My wrapper appends a "please continue" block to every user turn**

We have Go middleware that adds a short text block to each user message before it goes to the Claude API. We're now adopting programmatic tool calling. Does the middleware need a special case?

**Answer:** It does. With programmatic tool calling, where a tool's `AllowedCallers` names the code execution tool, the user message that answers a pending call must hold only `tool_result` blocks. A text block in that message breaks the rule, however short it is. In the Anthropic Go SDK the pending call arrives as a `ToolUseBlock`, so have the middleware skip the reply to it. That same request also needs the container id, passed as `anthropic.MessageCreateParamsContainerUnion{OfString: anthropic.String(id)}`, or the API rejects it.